**Q: If I ask Claude to research something with the Parallel plugin installed, I figure it's supposed to use the deep research skill by default. Am I wrong?**

Yes, the default is meant to be the opposite. The description of the `parallel-deep-research` skill in the Parallel plugin for Claude says to use it "ONLY" when the user explicitly says 'deep research', 'exhaustive', 'comprehensive report', or 'thorough investigation'. A request without that explicit wording isn't supposed to trigger it.

The stated reason is time and cost: the skill is slower and more expensive than `parallel-web-search`. If you want the deeper treatment, use one of those four phrases in your request. The plugin's listing also says that deep research with citations requires signing in.